**Q: Before I roll out some Claude Code hook scripts, what should I do to keep them safe?**

Hooks run arbitrary shell commands with your user permissions, so weigh the risks before running any command through them. The claude.com article "Claude Code power user customization: How to configure hooks" (December 11, 2025) suggests considering four practices:

- Validate and sanitize the input your script reads from stdin, where hooks receive their JSON event data.
- Quote shell variables to prevent injection.
- Refer to scripts by absolute path.
- Avoid processing sensitive files such as `.env` or credentials.

The article's formatter example shows a quoted variable in a hook command:

```json
"command": "prettier --write \"$CLAUDE_TOOL_INPUT_FILE_PATH\""
```